**Briefing: Five Authorities Detailed in Rhizome AI's Enterprise Coverage**

Rhizome AI is a Claude Marketplace plugin for questions about health authorities. According to its listing, Enterprise accounts can search 50+ databases beyond the general datasets, and all of these additional databases are translated to English. This briefing covers five of the authorities in that set.

**Japan (PMDA).** Enterprise accounts can search reviews, guidance, the Japanese Pharmacopoeia and jRCT/UMIN trials.

**China (NMPA/CDE).** The coverage has the longest list of the five. It runs from product reviews and CDE acceptances through guidance, regulations, announcements and consultations. It also includes clinical trials, ChiCTR among them, and human genetic resources rules.

**South Korea (MFDS).** Reviews, guidance, notifications and clinical trials are included, along with regulations for drugs, biologics and devices.

**Brazil (ANVISA).** The data consists of guidance, legislation, clinical research guidance and CONEP resolutions.

**Taiwan (TFDA/CDE).** Rhizome lists guidance, announcements, drug safety communications, regulatory notices and drug/device laws.

Guidance is named for all five authorities. Reviews and clinical trials are named for Japan, China and South Korea. The abbreviation CDE appears in two entries, paired with NMPA for China and with TFDA for Taiwan.